How a Claude API request is put together is visible only in the code that builds it. Whether every call needs every tool it sends, what `max_tokens` is set to, and whether images go in at full size are structural facts, and measured totals cannot display them. So a developer who already holds reports from the Usage and Cost Analytics API still opens the request-building code to complete the cost profile.